A presentation specialist at a bank has already packaged the firm's slide design for Claude and wonders whether a company summary slide will pick it up. With the `/one-pager` command in the Investment Banking plugin (Anthropic's anthropics/financial-services repository), that check comes before the slide is built. The command tells Claude to look in the skills directory for existing template skills:

```bash
ls skills/ | grep -E "ppt-template|brand-guidelines"
```

Names such as `techcorp-ppt-template` or `gs-brand-guidelines` are the kind of match it expects. If any template skills exist, Claude lists them to the user and asks which one to use, or whether the user would prefer a clean professional format. It then loads the chosen template with `skill: "[template-name]"`. The specialist's packaged design appears in that list if it sits in the skills directory with `ppt-template` or `brand-guidelines` in its name.